**Q: So a confirmed rate in the plant profile is as good as an environment variable for quote-build?**

That's right. The quote-build skill in Anthropic's Claude for Manufacturing plugin treats a confirmed rate as the plant's own number, as much as one set in an `MFG_*` variable such as `MFG_LABOR_RATE`. "Confirmed" means the rates file records the rate as given by a named person on a date and approved at onboarding.

Such a rate prices the job without the "placeholder rate — not confirmed" label that provisional rates carry. On the internal cost sheet it is cited in this form:

```
plant profile, confirmed by <name> on <date>
```

It is left off both the assumptions list and the gaps list.